**Q: Finance wants our session budgets to match what we really pay. Which knobs on a self-hosted Claude Managed Agents server feed into the cost calculation?**

There are two. `pricing.models` holds per-model token prices, and `pricing.session_runtime_per_hour` is the price in US dollars of each hour that a session runs. The server uses both to compute a session's cost for session budgets. The hourly price defaults to `"0"`, so running time adds nothing until you set it, either in the YAML settings file or through `CMA_PRICING__SESSION_RUNTIME_PER_HOUR`. In the file, wrap every price in quotes:

```yaml
pricing:
  session_runtime_per_hour: "2"
  models:
    acme-sonnet:
      input: "3"
      output: "15"
```

Watch the units. These prices are in dollars, while a budget's own amount is in cents, so "500" means $5.